**Requiring an action, and getting a wait**

A restaurant-supply ordering bot on the Claude Messages API must respond with a tool call on certain turns, so the developer forces tool use. Supplier quotes are slow and run as async tools. The dispatch code assumes a forced call will always name one of the ordering functions, and it crashes when a different tool name appears.

Forcing tool use is supported with async tools wherever the model and the thinking setting allow forced tool use. The wait tool, which Claude calls to wait on a running call, is one of the entries in `tools`, and a forced choice can pick it.

The dispatcher should therefore handle a wait call as a possible outcome on forced turns. The developer should also confirm that the chosen model and thinking setting permit forcing, since support depends on both.